# The shape of a List Connector Request Requesters response

The Connectors API, a beta part of the Claude API open only to Claude Enterprise organizations, can report which members asked for a particular connector from the connector directory. The endpoint is `GET /v1/organizations/connector_requests/{directory_connector_id}/requesters`, and every call needs the header `anthropic-beta: ce-connectors-2026-09-16`. Claude Platform (Claude Console) organizations and organizations with HIPAA readiness enabled cannot use it.

A 200 response is a JSON object with two keys at the top. `data` holds the requester entries, one per request and newest first. `next_page` holds a token for fetching more entries, or null.

```json
{
  "data": [
    {
      "actor": {
        "email_address": "email_address",
        "name": "name",
        "type": "user_actor",
        "user_id": "user_id"
      },
      "created_at": "2019-12-27T18:11:19.117Z",
      "directory_connector_id": "directory_connector_id",
      "resolution_id": "resolution_id",
      "resolved_at": "2019-12-27T18:11:19.117Z",
      "resolved_by": {
        "email_address": "email_address",
        "name": "name",
        "type": "user_actor",
        "user_id": "user_id"
      },
      "status": "approved",
      "type": "connector_request_requester"
    }
  ],
  "next_page": "next_page"
}
```

Eight fields make up an entry: `actor`, `created_at`, `directory_connector_id`, `resolution_id`, `resolved_at`, `resolved_by`, `status` and `type`. The last of these never varies: it always reads `connector_request_requester`, which marks the object as a requester entry.

The `directory_connector_id` inside each entry is the ID of the connector's directory listing (prefixed `mcpd_`). It names the Connector Request that the entry is part of, so an entry keeps that link even when it is stored apart from the URL that fetched it.